**How much content fits in one Anthropic SDK span?**

By default the answer is 0.75 MB, counted per OpenTelemetry span. An application that needs a different limit changes it through the option named `traces.max_content_bytes`. Rust exposes it as `Traces::max_content_bytes()`, Go as `option.WithOpenTelemetryTracesMaxContentBytes()`, C# as `Traces.MaxContentBytes`, and the TypeScript, Java and PHP SDKs as `traces.maxContentBytes`. To configure the Anthropic SDK from the environment instead, set `ANTHROPIC_OPEN_TELEMETRY_TRACES_MAX_CONTENT_BYTES`, keeping in mind that an `open_telemetry` value in code takes precedence.